`connector_name` is the stable key for sorting and pagination in results from Get Connector Usage, the beta Claude API endpoint for Claude Enterprise organizations (`read:analytics` scope required). On some rows it holds an opaque connector id rather than a readable name. Those rows get a human-readable label in `connector_display_name`, resolved at request time from the organization's connectors, including ones that have since been removed. A `connector_name` filter also matches such rows by their display name:

```
GET /v1/organizations/analytics/connectors?filter[]=connector_name:{value}
```